**Q: Does Anthropic publish anything for Claude Code that helps draft a clinical trial protocol?**

Yes. Anthropic's life-sciences GitHub repository, which serves as the Life Sciences Marketplace for Claude Code, includes the clinical-trial-protocol-skill. It generates clinical trial protocols for medical devices or drugs, beginning from an intervention idea, meaning the device or drug you want to study. Its architecture is modular and waypoint-based: each step of the workflow is a separate subskill file, and the analysis data is saved as JSON or markdown files, called waypoints, in a `waypoints/` directory. To add the marketplace and install the plugin in Claude Code, run:

```bash
/plugin marketplace add anthropics/life-sciences
/plugin install clinical-trial-protocol@life-sciences
```